**Q: I installed Claude Code with the native installer, not npm. Any reason to allow the npm registry through the firewall?**

There can be, because installing Claude Code is only one of three uses of `registry.npmjs.org`. Plugin installs need it to fetch npm-source plugin packages and to install plugins' Node.js package dependencies. MCP servers launched with `npx` need it as well. Those two uses apply regardless of how you installed Claude Code.

The third use is the one you're thinking of: it is the package registry for npm and bun installs of Claude Code itself, which need it unless your organization mirrors the registry.